**Reviewing code that can block actions**

Ravi reviews a colleague's Claude Code mod, a plugin whose code registers event handlers. Some handlers can refuse an action, and he has been reading every file to see which ones have a `.catch` handler.

The JSON report from `claude plugin validate` shows this directly:

```bash
claude plugin validate ./first-mod --json
```

Under `contents`, `gatingHooks` reports whether each mod hook that can refuse an action, such as a `tool.call` hook, has a `.catch` handler. Every item gives `module`, `pattern`, `hook`, and `hasCatch`. It requires Claude Code v2.1.290 or later.

Two more fields under `contents` help the review, and both require v2.1.326 or later. `modules` has one item per hooks module, with fields such as `hooks` and `uses`, and is `null` when it's unknown which code loads. `wasm` gives the WebAssembly that each hooks module compiles.